Writing his first instruction file for an agent, a solutions consultant is stuck on the header. He can describe the topic, but he also wants the header to say when the file should be pulled in.

The reorder-policy skill from Anthropic's StockPilot workshop (Code with Claude 2026, in the `anthropics/cwc-workshops` repository) shows a header that does both jobs. StockPilot is an example inventory agent, and the YAML frontmatter at the top of the skill's SKILL.md has two fields:

```yaml
---
name: reorder-policy
description: How to decide whether and how much to reorder a SKU. Load this whenever a task involves reorder recommendations, purchase orders, or "should we restock" questions.
---
```

The `name` identifies the skill. The first sentence of the `description` gives its subject, deciding whether and how much to reorder a product. The second lists the occasions for loading it: reorder recommendations, purchase orders, and "should we restock" questions.